While finishing a directory tool for a coworking space, a freelance developer gets stuck on the reply itself. She has two member records and isn't sure whether they need a key such as `users` around them.

They don't under SEP-2106, a Model Context Protocol (MCP) proposal created on 2026-01-06 and now Final. Its `list_users` response carries a `content` array with a text block, and next to it `structuredContent`, the structured result, as a bare array:

```json
{
  "content": [
    {
      "type": "text",
      "text": "Found 2 users: Alice (u1, alice@example.com) and Bob (u2, bob@example.com)."
    }
  ],
  "structuredContent": [
    { "id": "u1", "name": "Alice", "email": "alice@example.com" },
    { "id": "u2", "name": "Bob", "email": "bob@example.com" }
  ]
}
```

The array has to conform to the tool's `outputSchema`. The text in this example is a readable summary, but older clients may reject non-object `structuredContent`, so a server returning an array MUST also emit a `TextContent` block containing the serialized JSON for them to fall back on.